User profile endpoints, the ones under `/v1/user_profiles`, are not part of Microsoft Foundry. A user profile is the record whose ID attributes a request to one of your end customers. When your Claude in Microsoft Foundry deployment is hosted on Anthropic, you create these records in an organization on the Claude API. That organization's credentials serve only to manage user profiles, and your requests to Claude keep using Foundry credentials. A deployment hosted on Azure is a different case: contact your Anthropic account team before sending any user profile IDs.